**`keep-names.sh` and `CMA_PG_USER`**

`keep-names.sh` records the database and volume names in `.env` for self-hosted Claude Managed Agents on Docker Compose. Without those names, Compose stops with `required variable CMA_PG_USER is missing a value`. During an upgrade, don't add `CMA_PG_USER` or other names by hand unless the script's error asks for them. With only that variable, or with a wrong volume name, the stack starts with an empty database.